**Decision guide: picking components and a marketplace source for a Claude Enterprise plugin**

A team building a plugin (a package that extends Claude for members of a Claude Enterprise organization) makes two early decisions: which components to include, and how the plugin reaches its marketplace, the container that holds it.

*Which component fits the need?*

| Need | Component |
| --- | --- |
| Claude should load instructions and files when a task calls for them | Skill |
| A member should run a saved prompt by typing `/` plus its name | Command |
| Claude should pass part of a task to a helper with separate instructions | Agent |
| An action should run by itself on a session event, such as before a tool use | Hook |
| Claude should reach tools and data in another system over the Model Context Protocol | MCP server |
| Claude should be able to run a command-line program | CLI |

These choices do not exclude each other, because a plugin takes any mix of the six. Its name must be unique within the marketplace that holds it.

*Which source fits the workflow?*

Choose `manual` if plugins should be uploaded. Uploads happen in claude.ai or, when the marketplace belongs to the organization, through the Plugins API. A pipeline that publishes through the API therefore needs an organization-owned `manual` marketplace.

Choose `github`, `gitlab` or `public_git` if plugins should be synchronized from a Git repository that the marketplace's owner connected. That choice makes the repository the place for changes. A synchronized marketplace accepts no uploads, and the Plugins API cannot delete its plugins, since the next synchronization would reverse either change. Edit the repository to make such changes.